`claude_args`, the Claude Security GitHub Action's input for extra Claude Code arguments, is where a deny rule has to be passed if it is to apply during a scan. A scan loads none of the repository's Claude Code settings, so a rule stored there is not picked up.

```yaml
claude_args: --disallowedTools "Read(./secrets/**)"
```

A `Read` rule does not stop every shell command, so secrets should be kept out of the repository.